# Code review: a triage hook for a shared Claude Code mod

The submitted JavaScript hook handles a registered `/triage` command by calling `$.model.complete`, which sends one prompt to a model. Other people will run the mod.

```javascript
on('command.run', { command: 'triage' }, async ($, e) => {
  const r = await $.model.complete({
    model: 'haiku',
    system: 'Reply with one word: bug, feature, or question.',
    prompt: e.args,
  })
  return { text: 'Label: ' + r.text.trim() }
})
```

**Comment 1: `r.text` may be missing.** When the Claude API fails, the call doesn't reject. It returns a result whose `isAnswered` is `false`, with the explanation in `r.reason` and no `text`. Test `r.isAnswered` first.

**Comment 2: bound the call.** One word needs few tokens, and a timeout makes the call give up. The revised body is:

```javascript
const r = await $.model.complete({
  model: 'haiku',
  system: 'Reply with one word: bug, feature, or question.',
  prompt: e.args,
  maxTokens: 20,
  timeoutMs: 15000,
})
return { text: 'Label: ' + (r.isAnswered ? r.text.trim() : 'unknown') }
```

The call now stops after 15 seconds, and an unanswered call prints `Label: unknown`.

**Comment 3: rejection is still possible.** `$.model.complete` does reject when Claude Code won't send the request, as happens if the user's organization blocks the model. The `isAnswered` test doesn't cover that case, so wrap the call in `try` and `catch` if the command should report it.

**Comment 4: the planned follow-up.** The author intends to add long labeling rules to `system` and cache them with prompt caching. Put them at the start of `prompt` instead. Either field works only when requests are known to go directly to the Claude API with an API key or a Claude subscription, and the author of a shared mod doesn't choose each user's provider.